The Compliance API Activity Feed is where an organization reads Access Transparency events, the records of human access to its covered content by Anthropic personnel. Two credential types can read it: a Compliance Access Key or an Admin API key. Order matters for the Admin API key. It has to be created after the Compliance API is turned on, since a key created earlier can't read the feed.